Backstage at a theater, a stage manager's assistant sends Claude the full play script and a set of cue notes for the current scene. The script is needed all evening with long gaps, while the notes matter only briefly. The developer's draft lists the notes first.

A single Claude API request can mix 1-hour and 5-minute prompt cache breakpoints, with one constraint on order: entries with the longer TTL (cache lifetime) come before shorter ones. A 1-hour entry must appear before any 5-minute entry, so the script moves to the front. In the Python SDK, this list is passed as `system`:

```python
system = [
    {
        "type": "text",
        "text": "Full play script...",
        "cache_control": {"type": "ephemeral", "ttl": "1h"},
    },
    {
        "type": "text",
        "text": "Cue notes for this scene...",
        "cache_control": {"type": "ephemeral"},
    },
]
```

The second block has no `ttl`, so it uses the default 5-minute lifetime. The 1-hour duration carries an additional cost.